Two weeks after publishing a status page for an office relocation, an operations coordinator finds it out of date: one workstream finished and another slipped. She dreads rebuilding it and sending everyone a fresh link.

With the project-artifact plugin for Claude Code, neither is necessary. In any later session she says:

```
refresh the artifact
```

The plugin remembers which sources the project uses and the URL it was published to. It gathers the live state of those sources again, redeploys the page to the same URL, and replies with a short summary of what changed. Colleagues who saved the original link see the updated version at that address, and she can read the summary to learn what moved since the last refresh.